**Q: Does timing matter when I set up the Claude Desktop extension allowlist? I was going to do it Monday at 10 a.m.**

Consider moving it to off-hours. On Team and Enterprise plans, as soon as an Owner or Primary Owner enables the desktop extension allowlist, the Claude desktop app turns off installed extensions that aren't listed. While you are still adding the approved ones, users can find extensions they depend on switched off. Working at a time when few people are active minimizes that disruption. An extension installed from the in-app registry turns back on after you add it, the next time the app checks the allowlist, whereas one installed from a file stays off.